**An overview of the Claude Academy course "Model Context Protocol: Advanced Topics"**

Claude Academy has a course called "Model Context Protocol: Advanced Topics", which deals with the Model Context Protocol (MCP). Its outline is split into three parts, in this order: "Core MCP features", "Transports and communication", and "Assessment and next steps".

The opening part, "Core MCP features", treats three subjects: sampling, log and progress notifications, and roots. Every subject gets two entries, a lesson first and a walkthrough directly after it, so the part has six entries:

1. Sampling
2. Sampling walkthrough
3. Log and progress notifications
4. Notifications walkthrough
5. Roots
6. Roots walkthrough

The middle part, "Transports and communication", consists of five lessons. It begins with "JSON message types", moves on to "The STDIO transport", and then gives three consecutive lessons to StreamableHTTP: "The StreamableHTTP transport", "StreamableHTTP in depth", and "State and the StreamableHTTP transport". None of these five titles is labeled as a walkthrough, which sets this part apart from the paired layout of the first.

"Assessment and next steps" closes the course. It holds the only quiz, "Assessment on MCP concepts", which Claude Academy lists at 8 minutes and marks as "Quiz 1 of 1". The quiz comes right after "State and the StreamableHTTP transport", and the completion badge is the item that follows it.